**A status line that never reached the chat window**

A chat interface that renders only `text` blocks can show nothing between a user's request and Claude's next tool call, even though Claude wrote a sentence there. The cause lies in how some Claude models return output on the Claude API: words that precede a tool call can come back as a `thinking` block. A call to `wait`, the async tools tool for pausing until a slow result is ready, counts as such a call. Reading that block may not help, because on those models it is empty while `thinking.display` has its default value.